The operator service account is a non-human account in a developer's Claude organization that belongs to the developer's OAuth app. Under Linked billing, the beta feature that lets customers pay for Claude usage through their own Claude organization, the developer's back end sends a customer's Claude API requests as this account. It is the only account that can bill linked customers.